`Upload::from_bytes` in the Anthropic Rust SDK creates a Files API upload from data held in memory instead of from a file on disk. Its two arguments are the bytes and a filename. The MIME type is set afterward with `content_type()`, the same call used with `Upload::from_path`, which is the constructor for files on disk.

```rust
let upload = Upload::from_bytes(bytes, "report.pdf").content_type("application/pdf");
```